# Worked example: two wallets, one asset, two cost basis modes

Suppose an organization on Tres Finance has two wallets that both hold Ether, and one of them also holds a second asset type. This example applies the patterns in the TRES Finance plugin's `tres-erp-rule-suggestions` skill, which designs ERP rules that map transactions to accounts.

**Inventory in by_asset mode.** Both wallets' Ether lands in one inventory account. The skill notes that sharing an account among wallets with the same asset matches the cost basis pool.

**Inventory in by_wallet mode.** The `wallet` becomes the primary condition. For the wallet that holds two asset types with different accounts, a wallet + asset rule picks out Ether, and a catch-all handles the rest:

```
wallet=0x... + asset_class=Ether → inventory_account=<ETH account>
wallet=0x... → inventory_account=<default for this wallet>
```

**Income and expense.** These rules are typically tag-based, carry no wallet conditions and apply to both wallets alike:

- A transaction with a product DEPOSIT tag gets `income_account=<liability account>`.
- One with a product REDEMPTION tag gets `expense_account=<liability account>`.
- One tagged MARKETING gets `expense_account=<expense account>`.

**A swap.** Tags such as SWAP and BRIDGE use a clearing rule, which is symmetric: income and expense point to the same account. In the skill's `rules.json` format, that account is `"131"` in both fields:

```json
{
  "name": "Clearing",
  "conditions": {
    "tags": ["SWAP", "BRIDGE", "INTERNAL TRANSFER"]
  },
  "accounts": {
    "income_account": "131",
    "expense_account": "131"
  },
  "is_ignore": false
}
```

A swap from either wallet matches this one rule for its income and expense fields, while its inventory account comes from whichever inventory rule fits the mode.